**Migration memo: moving a service from Claude Sonnet 5 to Claude Sonnet 5.6**

*What changes.* Claude API rate limits belong to model groups. Sonnet 5 has limits of its own, whereas Sonnet 5.6 shares its requests per minute (RPM), input tokens per minute (ITPM), and output tokens per minute (OTPM) with Sonnet 5.5, including any limit increase or workspace rate limit. If another team already runs Sonnet 5.5, both draw on one allowance. Opus 5.6 with 5.5, Fable 5.1 with Fable 5, and the Opus 4.x models are pooled the same way.

The request ceiling goes up. Sonnet 5 allows 1,000 RPM on the Start tier, 5,000 on Build, and 10,000 on Scale, as do Opus 5, Opus 4.x, Sonnet 4.6, and Haiku 4.5. Sonnet 5.6/5.5 allows 4,000, 10,000, and 13,000, matching Fable 5.2, Fable 5.1/5, Opus 5.6/5.5, and Haiku 5.5.

*What stays the same.* Token limits are identical across all Opus, Sonnet, and Haiku groups:

| Tier | ITPM | OTPM |
| --- | --- | --- |
| Start | 2,000,000 | 400,000 |
| Build | 5,000,000 | 1,000,000 |
| Scale | 10,000,000 | 2,000,000 |

The service's mix of `inference_geo: "us"` and `inference_geo: "global"` requests also needs no separate budget, since all `inference_geo` values draw from one rate limit pool.

*Rollout.* Shift traffic in stages. A ramp limit caps how quickly an organization's token usage on a model can grow, each model has its own, and a sharp increase can return 429 errors. Heavy volume on Sonnet 5 should therefore move to Sonnet 5.6 gradually.